**New to the Python SDK here. What does a US-only call to Claude Opus 5.6 look like on Claude Platform on AWS?**

Import `AnthropicAWS`, create the client, and add `inference_geo="us"` to the Messages API call:

```python
from anthropic import AnthropicAWS

client = AnthropicAWS()
message = client.messages.create(
    model="claude-opus-5-6",
    max_tokens=1024,
    inference_geo="us",
    messages=[{"role": "user", "content": "Hello!"}],
)
print(message)
```

The `inference_geo` value keeps inference for this request within US data centers, where a 1.1x pricing multiplier applies. No constructor arguments appear because the client picks up `AWS_REGION` and `ANTHROPIC_AWS_WORKSPACE_ID` from the environment. The model ID `claude-opus-5-6` matches the first-party Claude API, with no `anthropic.` prefix.